**We added our org's plugin repo to claude.ai without auto-sync. Do I have to delete it and add it again to change that?**

There's no need to recreate it. In **Organization settings** on claude.ai, go to **Marketplaces**, open the marketplace (the synced repository that holds your plugins), and switch on **Sync automatically**.

Then check the webhook status, since the webhook is how a push reaches claude.ai. If the page shows **No webhook yet**, select **Configure webhook** and follow it with **Enable webhook**. Once automatic sync is working, a push to the repository's default branch triggers a sync of the marketplace.